The Zoom plugin's Meeting SDK Android runbook, `RUNBOOK.md`, calls itself "an operational convention (recommended), not a required skill file." It belongs to the partner-built Zoom plugin for Claude in the anthropics/knowledge-work-plugins repository. The runbook names a different file, `SKILL.md`, as the entrypoint of the skill, so the runbook is a recommended companion rather than a required part of it.